Parallel tool call handling in a hand-written Claude API loop has three steps. First, walk through all of `response.content` and pick out each `tool_use` block. Second, create one `tool_result` for every such block. Third, add two messages to the history: the assistant's content, then a single user message that contains the whole list of results. In Python, `run_tool` being the application's own function:

```python
tool_results = []
for block in response.content:
    if block.type == "tool_use":
        result = run_tool(block.name, block.input)
        tool_results.append(
            {
                "type": "tool_result",
                "tool_use_id": block.id,
                "content": json.dumps(result),
            }
        )

messages.append({"role": "assistant", "content": response.content})
messages.append({"role": "user", "content": tool_results})
```